A logistics company runs its shipment-tracking backend on AWS, and its finance team wants Claude usage charged through AWS along with everything else. The developers would also like to sign in with the AWS IAM identities they already manage. Their plan needs file uploads, bulk jobs and hosted agents, not just chat.

Claude Platform on AWS fits this setup. Launched on May 11, 2026, it offers the Claude API on infrastructure that Anthropic manages and that you reach through AWS. AWS handles the billing, and requests authenticate with IAM. Through native AWS endpoints, the team can use the full Messages API, the Files API, the Message Batches API, Claude Managed Agents, Agent Skills, code execution and tool use. That list covers the uploads, the bulk jobs and the hosted agents in the plan.